A film location scout's app, written in Python, needs a forecast function and a file lookup, and neither should occupy the model's context until required. Claude Platform's tool search tool does this. In the Python SDK, the `tools` list passed to `client.messages.create` holds the search entry plus each function marked `"defer_loading": True`.

```python
client = anthropic.Anthropic()

response = client.messages.create(
    model="claude-opus-5-6",
    max_tokens=2048,
    messages=[{"role": "user", "content": "What is the weather in San Francisco?"}],
    tools=[
        {"type": "tool_search_tool_regex_20251119", "name": "tool_search_tool_regex"},
        {
            "name": "get_weather",
            "description": "Get the weather at a specific location",
            "input_schema": {
                "type": "object",
                "properties": {"location": {"type": "string"}},
                "required": ["location"],
            },
            "defer_loading": True,
        },
        {
            "name": "search_files",
            "description": "Search through files in the workspace",
            "input_schema": {
                "type": "object",
                "properties": {"query": {"type": "string"}},
                "required": ["query"],
            },
            "defer_loading": True,
        },
    ],
)
```

The search entry has only a `type` and a `name`, and it is never deferred. For this question, `claude-opus-5-6` searches the catalog, discovers `get_weather` and calls it.